Placing attendees into breakout rooms from a Zoom Web SDK app is a two-step job in the Zoom plugin for Claude's Breakout Rooms reference. Step one finds out who has no room yet, reading `response.result.unassignedAttendeeList` after a call to `ZoomMtg.BreakoutRoom.getUnassignedAttendeeList`. Step two sends a room ID in `targetRoomId` and a numeric `userId`, such as 12345678, to the assignment method, `ZoomMtg.BreakoutRoom.assignUserToBreakoutRoom`:

```javascript
ZoomMtg.BreakoutRoom.assignUserToBreakoutRoom({
  targetRoomId: 'room-id-here',
  userId: 12345678,
  success: (response) => console.log('Assigned:', response),
  error: (error) => console.error('Error:', error)
});
```